**One message ends the wait and carries the output**

Ending a pause and handing over new output happen together in async tools on the Claude Messages API. Both go in the next `user` message: whatever late results are ready for earlier tool calls, and a reply to the call with which Claude asked to pause. That reply is a plain `tool_result` block. Even when other work continues, it can't use `status: "running"`, because a `wait` call can't be answered with a running result.